An operations specialist has an AWS access key, a secret key and a session token in his shell. He wants to change a workspace's name on Claude Platform on AWS, but the curl command he found expects a bearer token and has no place for those three values.

The Update Workspace example for Claude Platform on AWS authenticates with AWS SigV4, a way of signing the request with AWS credentials, rather than with an `Authorization: Bearer` header. Three curl options carry the credentials: `--aws-sigv4`, `--user` and the `x-amz-security-token` header.

```bash
curl https://aws-external-anthropic.$AWS_REGION.api.aws/v1/organizations/workspaces/$WORKSPACE_ID \
    -H 'Content-Type: application/json' \
    -H 'anthropic-version: 2026-10-21' \
    --aws-sigv4 "aws:amz:$AWS_REGION:aws-external-anthropic" \
    --user "$AWS_ACCESS_KEY_ID:$AWS_SECRET_ACCESS_KEY" \
    -H "x-amz-security-token: $AWS_SESSION_TOKEN" \
    -H "anthropic-workspace-id: $ANTHROPIC_AWS_WORKSPACE_ID" \
    -d '{"name": "Workspace Name"}'
```

The access key and secret key go into `--user`, joined by a colon, and the session token travels in its own header.